**Q: We've written our own driver for Claude's browser toolset. My read is that the `run` script in the Browser Toolset Quickstart isn't tied to its example driver, so ours should slot in. Is that right?**

That's right. In the Browser Toolset Quickstart (anthropics/claude-quickstarts), `run.py` and `run.ts` use only the Anthropic SDK's abstract browser toolset, the class that the example Chrome DevTools Protocol driver subclasses. Another driver therefore works the same way. You build it, pass it in `tools`, loop over the SDK's tool runner, and close the driver when the loop ends.